A sandbox that runs with no filesystem rules at all is what `best_effort` produces on a Linux kernel lacking the needed enforcement, so the NVIDIA OpenShell quickstart for Claude Managed Agents warns against that setting. Its `policy.yaml` uses `hard_requirement` instead, which makes the sandbox refuse to start on such a kernel. When that refusal appears, the remedy is to change the kernel and leave the policy alone: the host needs a kernel on which the Landlock feature is turned on.